Priya runs the backend for a logistics startup. She deployed her new coding agent the same way she deploys her stateless web handlers, expecting each request to be a quick function call with nothing left behind. Then she noticed extra processes in the container and files accumulating on disk.

What she saw follows from how the Claude Agent SDK works. The SDK spawns a `claude` CLI subprocess and supervises it. That subprocess owns three things: a shell, a working directory, and session files on disk. A running agent is therefore a long-lived process tied to local state.

Priya has three decisions to revisit with that in mind. She has to allocate resources for processes that stay alive, decide how sessions persist given that their files are local, and work out how to scale across her tenants.